**Top-level fields in the Get Agent example response**

The example 200 response of Get Agent (`GET /v1/agents/{agent_id}`), a beta Managed Agents endpoint of the Claude API, has sixteen top-level fields: `id`, `archived_at`, `created_at`, `description`, `execution_identity`, `mcp_servers`, `metadata`, `model`, `multiagent`, `name`, `skills`, `system`, `tools`, `type`, `updated_at` and `version`. Two of them are `null` in the example, and `execution_identity` is an object with a single `type` key:

```json
"archived_at": null,
"execution_identity": {
  "type": "service_account"
},
"multiagent": null
```